**Sandbox-served custom tools**

Sandbox-served custom tools are an option in Claude Managed Agents (beta) for sessions that run in a self-hosted sandbox. The environment worker serves them from the sandbox. Among the tools it can serve are ones that wrap an MCP server located inside your network, which makes that server's functionality available to the session as a custom tool. The condition matters: this route is tied to sessions in a self-hosted sandbox.